A local session that ran in the Claude add-in for Google Sheets is labeled `office_agents/google_sheets` by the Claude Compliance API, and the Google Docs and Google Slides add-ins use `office_agents/google_docs` and `office_agents/google_slides`. Sessions in Claude for Microsoft 365 share the same prefix: Excel is `office_agents/excel`, PowerPoint is `office_agents/powerpoint`, Word is `office_agents/word` and Outlook is `office_agents/outlook`. When the app is not identified, the label is `office_agents` alone, which may be either family. These labels appear in the `product_surface` field returned by `GET /v1/compliance/apps/sessions/local`.